Heavy traffic with no matching token cost in Claude's analytics can come from requests covered by a Priority Tier commitment. In the beta Usage and Cost Analytics API, they add zero token cost on `/v1/organizations/analytics/cost`, and the fee for the commitment isn't included either. Switching to the legacy `cost_report` won't reveal those costs, because it omits them, unlike the legacy `usage_report/messages`. To identify the requests, look on `/v1/organizations/analytics/usage` for `service_tier: "priority"`.